**Specific Google data** is one of the **Access to Google data** options an administrator can choose in the Google Admin console when allowing the Claude Console for Claude Models on Google Cloud (Anthropic managed). Under it, the app can request only the scopes the administrator specifies. Specify all three: `openid`, `email`, and `https://www.googleapis.com/auth/claude.api`. The `email` scope is also written `https://www.googleapis.com/auth/userinfo.email`.